Halfway through reworking a clinic's appointment calendar page, Owen is tempted to fire off the one-step command that would send his branch for review. He hasn't run his tests yet, and one screen is unfinished.

The README of Anthropic's Commit Commands Plugin for Claude Code advises waiting. Its best practices for `/commit-push-pr`, the command that commits, pushes and creates a pull request in one step, say to use it when you're ready to create a PR and to ensure all changes are complete and tested. For routine commits during development, the README points to `/commit`, which suits Owen's current state.

Once the work is finished and tested, he runs `/commit-push-pr`. Claude analyzes the full branch history for the PR description, and the command provides the PR URL. The README then advises reviewing that description and editing it if needed.